**Q: Adspirer Ads Agent: how many tools, and for what?**

The Adspirer Ads Agent plugin, listed in the Claude marketplace, provides 91 tools. They span four areas of advertising work: keyword research, campaign creation, performance analysis and budget optimization. All 91 are accessible conversationally, which means you reach them by describing in natural language what you want done. The count of 91 covers the plugin as a whole, across the four platforms that it supports, which are Google Ads, Meta Ads, TikTok Ads and LinkedIn Ads.